**Q: I asked Claude Code to change a few lines in a really old source file we inherited, and the edit came back with "File is not valid UTF-8". Did it half-write something? I'm nervous about opening it.**

Your file is exactly as it was. Claude Code refused the change and wrote nothing.

That message appears in the tool result when Claude uses the Edit, Write, or NotebookEdit tool on a file whose bytes don't decode as UTF-8. It covers three kinds of file:

- Text saved in a legacy encoding such as Windows-1252, Shift-JIS, or GBK
- UTF-8 text with damaged or cut-off characters
- Binary files

To proceed with a text file, either have Claude make the change with a shell command that works in the file's own encoding, or convert or repair the file first.